**Seeing code execution and call volume in a usage report**

How many calls did we make, and where is code execution? Claude's legacy usage report answered neither question: it had no request counts and omitted code execution. The beta Usage and Cost Analytics API covers both. Code execution is listed among the usage rows and is recognizable by `model: null`, which per-model code has to tolerate. Usage rows include a `total_tokens` figure, and call volume comes from `requests`, which the usage and cost endpoints both provide.